The operations lead at a tutoring company describes her wish loosely: some Zoom chores should run the same way every time, while other requests should be left to an AI that picks the tools to use. She can't tell whether this is one kind of project or two.

When she runs `/setup-zoom-mcp`, a skill in the partner-built Zoom plugin from Anthropic's knowledge-work-plugins repository, the first step of its workflow tells Claude to sort out exactly this. Claude is to determine whether the goal is deterministic automation (fixed, repeatable steps), AI tool orchestration (an AI working through tools), or a hybrid of the two. The classification comes before the steps that consider whether MCP is appropriate and whether REST API responsibilities must be defined as well, so she should describe both kinds of work when she invokes the command.